**`retention_elapsed` placeholders and 404s on local transcripts**

`retention_elapsed` is the reason on the single `content_unavailable` placeholder that opens a Compliance API local session transcript (Claude Enterprise) when the session's earliest calls have aged past retention. The retained messages follow it. Once every call has aged out, the messages endpoint returns 404 Not Found. It also returns 404 for sessions that do not exist, sessions in organizations the key cannot read, and sessions under zero data retention. A malformed session ID returns 400 Bad Request.